Claude Security's public beta for Claude Enterprise customers, announced by Anthropic on October 21, 2026, came with an offer of free usage credits. Organizations were offered up to $25,000 in credits each month for two months, for usage through December 31, 2026. The announcement pointed to the offer's full terms, which apply to the credits.